# Troubleshooting structured outputs and message threads in the Anthropic Python SDK

**A parsed message shows `[TypeVar]` in its `repr()`, or will not pickle.**
Check the installed version. Before 2.17.0 (2026-12-03), `parse()`, the tool runner and message threads returned a generated subclass named `ParsedMessage[TypeVar]`. That release made them return `ParsedMessage` or `ParsedBetaMessage` itself, matching `stream()`, and did the same for `ParsedTextBlock` and `ParsedBetaTextBlock`. The suffix disappeared from `repr()` and the messages became picklable.

**`transform_schema()` returns an outdated schema after a model class changes.**
Version 2.16.0 (2026-12-01) made `transform_schema()` generate a model class's JSON schema once. A class whose schema changes after its first use keeps the first schema, which is how `parse()` and `stream()` already behaved. To regenerate on every call, pass the schema in place of the class:

```python
transform_schema(Model)                      # first schema is kept
transform_schema(Model.model_json_schema())  # generated on every call
```

**A message thread refuses a later turn although `system` and `tools` look unchanged.**
A thread checks `system` and `tools` on each turn. Look for an object that reports `dict` as its class without being a `dict`, such as a wrapping proxy or a lazy proxy. Version 2.21.0 (2026-12-14) began comparing such objects as mappings, so an equal one passed on a later turn continues the thread where it was previously refused. The same release reduced the time that threads spend on this per-turn check.